**A clear aesthetic direction and production code**

Picking a clear aesthetic direction and implementing production code with meticulous attention to detail is what Claude is said to do when it receives a frontend request, for example "Create a dashboard for a music streaming app", while working with a certain Anthropic plugin. The claim is the plugin README's own and names no model version. That plugin is Frontend Design, located at `plugins/frontend-design` in anthropics/claude-plugins-official on GitHub.